Every month, a finance analyst named Dele pulls Claude spending with a Python script written in early October 2026, then re-sorts the rows by hand in a spreadsheet. His company has also asked for totals per parent organization.

The usage and cost reports in the Anthropic Python SDK changed across three releases. Version 2.2.0 (2026-10-23) added usage and cost reports by dimension and marked the older reports as legacy, so his script is a candidate for moving to the newer reports. Version 2.7.0 (2026-11-09) added parent organization filtering and grouping to the usage and cost reports, which covers the new request. Version 2.15.0 (2026-11-30) added error codes for cost report size limits. Upgrading to 2.15.0 or later gives Dele all three changes.